Promptfoo prints the results for each row in the dataset to the terminal when the classification evaluation in Anthropic's claude-cookbooks repository is complete. After that, the results can be analyzed back in the tutorial notebook `guide.ipynb`. Promptfoo can also write results to an output file in many formats, with the path defined in `promptfooconfig.yaml`, and its web UI is available as an alternative.